**Q: Halfway through Claude for Manufacturing setup I typed our labor rate and said to put it in the config, though nobody had asked yet. What happens to it?**

The `onboarding` skill treats a rate typed unprompted as an answer to Step 10, the commercial rates step. It goes into the approval draft and is written only on a yes, and Claude is told not to restate it elsewhere in the reply.

One case differs. If that rate is already set in the environment through an `MFG_*` variable, the typed value is not stored and not repeated anywhere. Claude is to say, by name, that the rate is set in the environment, that the environment wins, and that the variable is where it changes.